**Q: Upbound Hub is the single API that sees across a whole Upbound deployment, correct?**

That matches how the `upbound-hub` skill describes it. This skill is part of the Upbound plugin in the Claude marketplace, and its description calls Upbound Hub "the central API for an Upbound Platform deployment". According to the same description, Hub gives one cross-fleet view. The things named in that view include control planes, spaces, realms, types, packages, resources and identity providers. The `upbound-hub` skill is used to query and mutate this API, and the plugin as a whole lists fleet-wide resource queries among the areas that its skills cover.